For a travel planner's interface, a developer wants to display which page the assistant is opening, then mark it as loaded. Guessing from the reply text is unreliable.

Streamed Messages API responses expose this directly when the web fetch tool, which retrieves webpages and PDFs, is enabled. A `content_block_start` event opens a `server_tool_use` block named `web_fetch`. Then `content_block_delta` events of type `input_json_delta` carry the URL in `partial_json`:

```sse
event: content_block_start
data: {"type": "content_block_start", "index": 1, "content_block": {"type": "server_tool_use", "id": "srvtoolu_xyz789", "name": "web_fetch"}}

event: content_block_delta
data: {"type": "content_block_delta", "index": 1, "delta": {"type": "input_json_delta", "partial_json": "{\"url\":\"https://example.com/article\"}"}}
```

The stream pauses while the fetch runs, then delivers the result:

```sse
event: content_block_start
data: {"type": "content_block_start", "index": 2, "content_block": {"type": "web_fetch_tool_result", "tool_use_id": "srvtoolu_xyz789", "content": {"type": "web_fetch_result", "url": "https://example.com/article", "content": {"type": "document", "source": {"type": "text", "media_type": "text/plain", "data": "Article content..."}}}}}
```

Match `tool_use_id` to the earlier block's `id` to mark the right page as loaded. The `web_fetch_result` holds the `url` and a `document`, and Claude's response continues afterward.